**Q: I thought the Claude model info just gave a single yes/no for effort and another for thinking. How would I tell whether `xhigh` effort or adaptive thinking in particular is available?**

It goes deeper than one flag each. In the example response of the Claude API's beta Get a Model endpoint (`GET /v1/models/{model_id}`), `capabilities.effort` carries an overall `supported` flag and also a separate `supported` flag for each level: `low`, `medium`, `high`, `xhigh` and `max`.

Thinking is broken down under `capabilities.thinking.types`, which has `supported` flags for `adaptive`, `between_tools`, `disabled` and `enabled`. The two paths you want are `capabilities.effort.xhigh.supported` and `capabilities.thinking.types.adaptive.supported`. Effort levels sit directly under `effort`, whereas thinking types are nested inside `types`.